**`tools` in the Python Agent SDK**

`tools` is the field of `ClaudeAgentOptions`, the configuration dataclass of the Claude Agent SDK for Python, that holds the tools configuration. Its type is `list[str] | ToolsPreset | None`, and its default is `None`. The preset dictionary `{"type": "preset", "preset": "claude_code"}` selects Claude Code's default tools.

```python
from claude_agent_sdk import ClaudeAgentOptions

options = ClaudeAgentOptions(
    tools={"type": "preset", "preset": "claude_code"},
)
```